The Claude Tag Sentry connector reaches new and existing threads differently. In a channel where it is on, new threads pick it up on their own. An existing thread needs a prompt: ask Claude to use the service by name, which here means naming Sentry in the request, for example by asking @Claude to use Sentry to pull an error's stack trace.